**Benchling's three Claude-powered assistants compared**

Benchling, an R&D platform for biotech, launched three AI assistants powered by Claude, each targeting a different pain point in scientific research. The figures below are those reported in Anthropic's case study on Benchling.

| | Data Entry Assistant | Notebook Check | SQL Assistant |
|---|---|---|---|
| Works from | Unstructured data in study reports or instrument files | Scientific documentation awaiting review | Requests written in plain English |
| Produces | Structured, searchable records | An initial review identifying errors and missing data | Database queries and dashboards |
| Stated benefit | Hours saved per study and fewer transcription errors | Better data quality and experiment reproducibility | Access to insights buried in data |
| Reported figure | Up to 2 weeks saved transforming complex data | Over 100 organizations using it | Scientific questions answered in seconds instead of hours |

The three reported figures measure different things. Data Entry Assistant's 2 weeks is an upper bound on time saved, SQL Assistant's figure is a change in how long an answer takes, and Notebook Check's figure counts adoption at the time of the case study.

The assistants also differ in how they relate to people. Notebook Check runs before human reviewers see the documentation, so it handles the first pass of a review. SQL Assistant is described as especially helpful to teams with limited technical expertise. Data Entry Assistant takes over manual transcription and converts disconnected documents into usable data.